**About 2× one way, 2.8× the other**

Those two multiples describe how wrong measured cost projections have been in Claude model × effort searches, with roughly 2× for optimistic errors and 2.8× for pessimistic ones. A pessimistic miss makes a model tier look costlier than it turns out to be. A team holding a single projected figure therefore has no proof that the tier is too expensive for the grid. To account for this, the cost-plausibility screen tests each tier against the whole documented error band instead of one point estimate.